# Design note: what to expect from caching a long-document chat

**Proposal.** A question-and-answer feature on the Claude API keeps one large document in the system prompt. Prompt caching, which stores prompt content for reuse, is enabled by adding `"cache_control": {"type": "ephemeral"}` to the system block and to whichever user message is newest. The expectations below draw on the multi-turn run in the Claude Cookbook prompt caching tutorial (August 14, 2024, claude-sonnet-4-5), whose document was a novel of about 187,000 tokens.

**Cache writes.** Expect one large write followed by small ones. Moving the marker forward stores just the fresh conversation content and does not rewrite the whole prompt. After 187,360 tokens on the first turn, the run's three later writes were 36, 258 and 305 tokens.

**Metrics.** A dashboard built on `usage.input_tokens` alone would badly understate prompt size, since that field read 3 on every turn. The bulk of the prompt was counted in `cache_creation_input_tokens` when written and in `cache_read_input_tokens` when read, so both belong on the dashboard.

**Latency.** The design should not promise that cached turns always return sooner. Generation time is untouched by caching and made up most of the remaining delay, according to the tutorial. A 22-token reply on the uncached first turn arrived in 5.79 seconds. Cached replies of 247, 293 and 300 tokens needed 8.29, 10.14 and 9.53 seconds.

**Quality.** The tutorial reported no drop: claude-sonnet-4-5 kept the same level of quality across its answers after the initial cache setup, when the prompt came from the cache.